**Are tokens the only thing to watch as screenshots pile up?**

*I budget my computer use agent purely by input tokens, and I've got plenty of headroom.*

Tokens are one constraint of several. A screenshot adds roughly 1,000–1,800 input tokens, but the Claude API also limits how many images a request holds and how large the request is. A long agent loop has to shorten its history before reaching those limits.

Tool result clearing helps only with the token side. It saves tokens without invalidating thinking, yet the cleared screenshots keep counting toward the image count and request size limits. To shorten the history itself, use on-demand compaction (beta) on models with preserved thinking, and prune older screenshots on other models.